`BetaServiceAccountWorkspaceMember` is the object returned by the Claude API's beta Create Service Account Workspace Member endpoint, `POST /v1/organizations/workspaces/{workspace_id}/service_accounts`, which adds a service account to a workspace. An example 200 response has six fields, with `type` set to `"service_account_workspace_member"` and `implicit` shown as `true`:

```json
{
  "created_by_actor_id": "created_by_actor_id",
  "implicit": true,
  "service_account_id": "service_account_id",
  "type": "service_account_workspace_member",
  "workspace_id": "workspace_id",
  "workspace_role": "workspace_admin"
}
```